`stream.get_final_message()` in the Anthropic Python SDK returns the complete `Message` object for a streamed Claude request, identical to what a non-streaming call returns. The SDK consumes the stream for you, which suits long responses whose events don't need incremental processing.

```python
client = anthropic.Anthropic()

with client.messages.stream(
    max_tokens=128000,
    messages=[{"role": "user", "content": "Write a detailed analysis..."}],
    model="claude-sonnet-5",
) as stream:
    message = stream.get_final_message()

print(next(block.text for block in message.content if block.type == "text"))
```